Max Junestrand, CEO of the legal technology company Legora, described his company's experience of Claude in Anthropic's customer story. "We have found Claude to be brilliant at instruction following, and at building agents and agentic workflows," he said. He also named the quality that mattered most to Legora: "Claude's exceptional intelligence is what truly sets it apart for us."